Dana runs a four-person bookkeeping practice. Whenever a new hire starts using Claude, she spends an afternoon with them hooking up services and recreating the same working instructions one piece at a time. She assumes a faster route would require a more expensive subscription.

Plugins in Claude solve this, and they are available on all plans. A plugin is a single package that bundles skills, connectors (links to outside services such as Gmail or Slack), and sub-agents. It customizes how Claude works for a role, a team, or a company. Dana's new hire can add one plugin and have a ready-to-go setup from the first conversation, with no need to configure each piece separately. Plugins are added from Customize in Claude's left sidebar, under the Plugins tab.